**Q: How many systems did Cyera hook up to Claude Cowork? And how many MCP servers did they write themselves?**

Cyera connected 40 tools to Claude Cowork, according to Anthropic's case study on the cybersecurity company. Slack, Salesforce, Asana, Google Drive and Notion are among them, and the result made one agent the front door to company systems. The count of homegrown MCP servers, meaning servers Cyera built in-house for Claude to connect to, is given two ways in the same case study. Its summary says seven. A Cyera executive quoted in it says, "We've connected 40 tools now to Claude Cowork, and we have built four or five homegrown MCP servers." The 40-tool figure is the same in both places.